Someone retyped a long AWS address by hand instead of pasting it, and now a coffee roaster's brew-guide writer on ECS cannot sign in to the Claude API. It uses Workload Identity Federation (WIF): AWS Security Token Service (STS) signs a token, and Anthropic trades it for an access token. The trade fails with a `401`.

The first suspect on the AWS side is the token's `iss` (issuer) claim, the most common cause there. The `issuer_url` registered with Anthropic must equal the account's STS issuer URL exactly. That URL is unique to the AWS account, has the form `https://<uuid>.tokens.sts.global.api.aws`, and appears under **IAM > Account settings** as **Get Token Issuer URL**. This command also retrieves it:

```bash
python3 -c "import boto3; print(boto3.client('iam').get_outbound_web_identity_federation_info())"
```

The authentication history page in the Claude Console gives the actual deny reason.